**Worked example: reviewing an upgrade ticket for the Anthropic PHP SDK**

A team runs a PHP service built on the Anthropic PHP SDK, whose repository is `anthropics/anthropic-sdk-php`. The service uses a release older than version 1, and a developer drafts a ticket for the upgrade:

> Move the service to version 1 of the Anthropic PHP SDK. Work through the steps listed in the SDK repository's migration page.

The tech lead reads the draft and keeps the first sentence, since version 1 of the PHP SDK exists and is the team's target. She rejects the second sentence. The migration page in the repository lists no steps, so whoever picks up the ticket would find nothing there to work through. All that page does is send readers on to a migration guide, meaning a document that describes how to move from one version to another, and that guide is part of the Claude API docs.

Her corrected ticket reads:

> Move the service to version 1 of the Anthropic PHP SDK (`anthropics/anthropic-sdk-php`). Follow the migration guide in the Claude API docs. The repository's own migration page only links to that guide.

The developer asks whether the ticket should still mention the repository page. The lead leaves the mention in, because its link is one way to reach the guide in the Claude API docs.